**Upload URL lifetime for Claude file transfers**

The upload target URL is the address that a remote MCP server hands Claude so that a user's file can be sent to the server's storage. It is part of the experimental File Uploads and Downloads extension (`io.modelcontextprotocol/files`). After the server returns it, the URL should stay valid for at least 20 minutes. If the server returns several targets in one upload request, the minimum is 75 minutes. A large file can reach the storage that late.